A developer maintains a warehouse agent on the Claude API that checks stock levels, reserves items and books shipments. Checking stock at several sites happens one tool call per response, which makes each order slow.

Parallel tool use, where Claude calls several independent tools in a single response, suits the stock checks. The first step is to confirm that the application code doesn't disable parallel calls. The application then has to run the calls concurrently and return all results in one user message, before any text.

Not every tool belongs in the concurrent group. Tools with side effects or ordering requirements may need to stay sequential. Reserving an item changes state, and a shipment has to follow its reservation, so the developer can keep those two in order while the independent stock lookups overlap.